**When deleting a Claude Tag Bundle credential fails, how do I tell why? Several different problems seem to share one HTTP status.**

Read `error.details.error_code` in the response body. That field holds the code for errors specific to the Claude API's beta Delete Bundle Credential endpoint (`DELETE /v1/organizations/claude_tag/bundles/{bundle_id}/credentials/{credential_id}`). The status alone is too coarse: `credential_read_only` and `bundle_on_call`, for instance, both come with HTTP 400, while `api_key_scope_missing` and `claude_tag_credentials_not_enabled` both come with HTTP 403. Branch on the code rather than only on the status. Your handler also needs a fallback, because this endpoint, like any method, can return the Claude API's general HTTP errors in addition to its own codes.